**Q: I was about to call my first hookify rule `hookify.rule1.local.md`. Is that OK, or is there a convention?**

Pick something else. The writing-hookify-rules skill of the hookify plugin (anthropics/claude-plugins-official) lists `hookify.rule1.local.md` as a bad name because it is not descriptive. It names two other bad ones: `hookify.md` is missing `.local`, and `danger.local.md` is missing the hookify prefix.

The convention is `hookify.{descriptive-name}.local.md`, stored in the `.claude/` directory. The skill's good examples each say what the rule is about:

```
hookify.dangerous-rm.local.md
hookify.console-log.local.md
hookify.require-tests.local.md
hookify.sensitive-files.local.md
```

All four have the `hookify` prefix, a descriptive middle part and the `.local.md` ending.